Whenever a visitor clicks "Plan my trip" on a campervan rental site, the PHP handler first defines a Claude assistant and then starts it working. The shortcut dates from the prototype, and launch is next week.

With Claude Managed Agents, that first step has to leave the handler. In production, `$client->beta->agents->create` belongs in one-time setup and should not be called in the request path, meaning the code that runs for each incoming request. Agents persist, so the handler needs only the stored agent ID, which it passes to `$client->beta->sessions->create`.

Creating agents and environments from PHP code is meant for cases where they must be provisioned programmatically, and even then the create call sits in setup. If the rental site has no such need, the recommended route is to define them as version-controlled files and sync them with `ant apply`.